# How to Start a Claude Cowork Task and Finish It on Another Device

These steps move one Claude Cowork task between devices without stopping it. The handoff works because Claude saves conversations and files to your account, where the browser, Claude Desktop, and the iOS and Android apps can all reach them.

1. **Check the message box.** If it shows separate **Chat** and **Cowork** options, you have the legacy interface and must select **Cowork** first. The Claude in Chrome side panel skips that selection. With no such options, there is nothing to select.
2. **Decide about memory before you begin.** For a conversation that neither uses your memory nor adds to it, open the **+** menu and turn off **Memory** before starting.
3. **Describe the task.** Where chat and Cowork are combined, any conversation will do. It begins as a chat and moves to the cloud once the task needs to run code or work with files.
4. **Watch your phone.** A notification arrives when the task finishes or needs your input.
5. **Open the same conversation on a second device.** From there you can check progress, answer Claude's questions, or redirect the work.
6. **Collect the finished output** on whichever device you have with you.

As an example, you might ask about a dashboard in the Chrome side panel, then open that conversation on desktop to work with the downloaded files. The order can also run from small screen to large: start on your phone and finish at your desk.